The request from a gym's class-booking backend succeeds, and the developer now holds a response object from Claude. She had sent a schema for the answer, and she is about to write her own code to dig out the text and decode the JSON by hand.

That step is already covered. With Claude structured outputs, which make the response follow a JSON schema, the Anthropic Python SDK supplies the parsed result. After a call to `client.messages.parse()` with `output_format`, it is read from `response.parsed_output`:

```python
from pydantic import BaseModel

client = Anthropic()


class Payload(BaseModel):
    message: str


response = client.messages.parse(
    model="claude-opus-5-6",
    max_tokens=1024,
    output_format=Payload,
    messages=[{"role": "user", "content": "Write a message: the yoga class is full."}],
)

print(response.parsed_output)
```

Here `Payload` is the Pydantic class that defines the schema, and `parsed_output` holds Claude's answer parsed against it.